**Porting note: moving a Claude Managed Agents monitor from curl to Go or C#**

A monitoring script for Claude Managed Agents keeps its logic when it changes client, but several names change. Managed Agents is in beta under the header `managed-agents-2026-04-01`. It is available in beta on the Claude API, Amazon Bedrock, Claude Platform on AWS, and Claude Models on Google Cloud (Anthropic managed).

The first piece to port is the lookup that explains an idle session. The `session.status_idled` webhook fires whatever the cause, so the script fetches the newest idle event from the session's event list. These are the three parameters:

| Parameter | Value | curl | CLI | C# and Go |
| --- | --- | --- | --- | --- |
| `types` | `session.status_idle` | `types[]` | `--type` | `Types` |
| `order` | `desc` | `order` | `--order` | `Order` |
| `limit` | `1` | `limit` | `--max-items` | `Limit` |

Keep the filter value exactly as written. The event is `session.status_idle`, and only the webhook ends in "d". When the returned event has `stop_reason.type` equal to `requires_action`, the session needs something from you, and `stop_reason.event_ids` names the events it is waiting on.

The second piece is the report of tool calls that the server denied or paused. It reads `evaluated_permission` on three event types: `agent.tool_use`, `agent.mcp_tool_use`, and `agent.custom_tool_use`. In Go and C# the field is `EvaluatedPermission`, and a Java or PHP port would use `evaluatedPermission`. If the monitor now covers multiagent sessions, extend the report so that it also lists the events of every thread.